For Claude for Excel, the current ZDR status is "not eligible." ZDR stands for zero data retention, Anthropic's arrangement (here the Legacy ZDR one) that prevents customer prompts and responses from being stored at rest once the response has been returned, except where needed to comply with law or combat misuse. Claude for Excel does not support that arrangement at present.